Having tested on Docker Compose, a developer at a sports ticketing startup moves the seating-map agent to the company's Kubernetes cluster. He expects abandoned sessions to lose their storage after a week, as idle ones did in testing, yet a month later the old volumes are still around.

Self-hosted Claude Managed Agents handles retention differently on the two platforms. On both, each session has its own `/workspace` volume holding the agent's files. The 7-day removal after the last turn is a Docker Compose rule. On Kubernetes, a volume stays until its session ends or until the session passes an idle limit that you set. The abandoned seating-map sessions never ended, and nobody had set a limit, so their volumes stayed.

He has two options on Kubernetes: free a session's volume when it is no longer needed, or set an idle limit so that forgotten sessions release their storage.